A lunch-ordering app at an accounting-software company wants team names and headcounts from Claude Enterprise instead of a stale CSV. Claude's Compliance API offers three group endpoints. List Compliance Groups, `GET /v1/compliance/groups`, returns a paginated list of role-based access control (RBAC) groups and groups provisioned through SCIM. Get Compliance Group fetches one by ID. List Compliance Group Members is called once for each group:

```bash
curl --fail-with-body -sS -G \
  "https://api.anthropic.com/v1/compliance/groups/rbac_group_01P9qRsTuVwXyZa2BcDeFgHjK/members" \
  -H "x-api-key: $ANTHROPIC_COMPLIANCE_ACCESS_KEY" \
  -H "anthropic-version: 2026-10-21"
```

Both lists, like the roles list, take the organization users endpoint's `limit` and `page` parameters, so the app passes `next_page` back as `page` while `has_more` is `true`. The Compliance Access Key needs `read:compliance_org_data` for groups and `read:compliance_user_data` for members.